**Can Claude Code play background noise and a chime when something happens? I switch between the terminal and the Desktop app.**

A mod can add both, but only one of your two surfaces will play them. A Claude Code mod gives its theme background sound and short sounds for events by passing `sound` to `$.theme.set`. The audio plays in the Claude Desktop app's Code tab. The terminal, the VS Code extension, and the mobile app play no theme sound.

`sound` requires Claude Code v2.1.329 or later in the Code tab, so check the version there first with `/status`. Earlier versions reject a `$.theme.set` call that includes `sound`. Theme sound also stays off until you turn it on with the speaker button in the session's title bar.